The k12-teacher-skills Individual Contributor License Agreement v2.2 includes a reservation of rights for the people and entities who contribute. Under it, a Contributor reserves all right, title, and interest in and to their Contributions. There is one exception, which is the license that the agreement grants to Anthropic, PBC and to recipients of software distributed by Anthropic.